**From a Git repository to a deployment on Ankra clusters**

Moving code out of a Git repository and into a running deployment on Ankra involves registering the application and working with three generated artifacts, namely the Dockerfile, the chart and `.ankra/pipeline.yaml`, the file tied to Ankra Pipelines. The target can be a single Ankra cluster or several. Claude users get this workflow through `ankra-applications`, one of the skills in the Ankra plugin from the Claude marketplace.